Vague board resolutions cause trouble in due diligence, so a resolution that says only "Approved the transaction" is of little use. A better one pins down the instrument: "Approved the Asset Purchase Agreement dated [date] between [Buyer] and [Company], substantially in the form attached hereto as Exhibit A". Anthropic's claude-for-legal repository uses this pair of examples to show Claude the level of precision wanted when it drafts unanimous written consents with the `/written-consent` skill of the corporate-legal plugin.